A genealogy app sends an agent through census records, one lookup after another. Wanting the whole search to stay modest in size, the developer keeps lowering a number in this Python call, yet long searches still add up:

```python
response = client.messages.create(
    model="claude-opus-5-6",
    max_tokens=16000,
    thinking={"type": "adaptive", "display": "summarized"},
    tools=tools,
    messages=messages,
)
```

In the Messages API, `max_tokens` covers a single request. A tool-call loop is a series of requests, and with interleaved thinking (reasoning between tool calls) Claude Opus 5.6 can think again after each result. The value therefore limits each step separately and puts no bound on the loop as a whole.

What fits the developer's goal is a task budget, which gives Claude a target for the turn. The `max_tokens` value remains the output limit for each individual request.